Answering support tickets directly in Slack with data drawn from Jira, internal documentation, Salesforce and Supabase is the job of a multi-source knowledge aggregator. Anthropic's customer case study gave this aggregator as an example of a complex automation that non-technical users can create with Agemo's Claude-based, chat-driven workflow automation platform, CodeWords.